**`zoom-webhooks`, `zoom-websockets` and `zoom-oauth`**

`zoom-webhooks` and `zoom-websockets` are the two skills that the Zoom plugin's `zoom-general` skill names for receiving Zoom event notifications. They differ by delivery: `zoom-webhooks` is for HTTP push, and `zoom-websockets` is for low-latency WebSocket delivery. A third skill, `zoom-oauth`, is the destination for implementing OAuth authentication, and it is listed for all grant types. The Zoom plugin is partner-built and sits in Anthropic's knowledge-work-plugins repository on GitHub.